**Q: I'm pretty new to Zoom OAuth, so bear with me. I assumed there's a single OAuth URL that handles both asking the user for permission and giving my app a token. Is that right?**

No, those two steps go to different endpoints. The OAuth troubleshooting page of the partner-built Zoom plugin, which lives in Anthropic's knowledge-work-plugins GitHub repository, lists one URL for each job:

```
https://zoom.us/oauth/authorize
https://zoom.us/oauth/token
```

The first, `https://zoom.us/oauth/authorize`, is for user consent, the permission step you described. The second, `https://zoom.us/oauth/token`, is for token exchange, the step where your app obtains its token. Both begin with `https://zoom.us/oauth/` and differ only in the last path segment. The plugin lists them under the heading "High-Frequency Endpoint Mistake".